**Second day in a row that our Claude API customer-owned storage bucket reads unhealthy. Email the Anthropic account team again?**

Not for the same failure. You tell your account team one time for each failure, and you do it at once, because Sealed Safety Data that doesn't reach your bucket might be lost.

With `status.healthy` at `false`, the full sequence is:

1. Tell your Anthropic account team.
2. Work on fixing the bucket.
3. About a day after `status.last_checked_at`, get the bucket again with `GET /v1/organizations/external_storage/{external_storage_id}` (beta header `anthropic-beta: efs-2026-10-01`, with an Admin API key or `org:admin` token).

You've reached step 3 and the value is still `false`, so loop back to step 2: keep fixing, then recheck about a day after the latest `status.last_checked_at`.